**How do I add a new version to an existing org plugin and then check which versions it has? TypeScript, please.**

Plugin versions have their own sub-resource in the beta namespace of the Anthropic TypeScript SDK, `client.beta.organization.plugins.versions`. For creating and for listing, the first argument is the plugin's ID:

```ts
client.beta.organization.plugins.versions.create(pluginID, { ...params })
// -> BetaPluginVersion

client.beta.organization.plugins.versions.list(pluginID, { ...params })
// -> BetaPluginVersionsPageCursor
```

Each of these targets /v1/organizations/plugins/{plugin_id}/versions. A POST to that path creates the version and returns a `BetaPluginVersion`, and a GET lists the plugin's versions as a `BetaPluginVersionsPageCursor`.